**Q: Our users run the same report every Monday. Can my Claude plugin give them a shortcut to trigger, so they aren't explaining the request each time?**

Yes, that's the job of a command. Commands in a Claude plugin are named actions that people run themselves. For a weekly report, a user would run something like this:

```
/your-plugin:weekly-report
```

Commands suit tasks that a person starts deliberately, as opposed to tasks they describe to Claude in their own words, so a recurring Monday report is a good match. They're an optional piece: include them when your users have tasks of that kind, and a plugin without any commands is still complete.